The 400 error containing `not available for HIPAA-configured organizations` concerns async tools in the Claude Messages API. It is returned when the request's organization has HIPAA readiness enabled and the request uses async tools, meaning that it has the wait tool, a running result, or a late result. Such an organization has no access to async tools. The remedy is to convert the async calls into ordinary calls, each with one final result, and to drop the wait tool from `tools`.